`role` is a read-only String attribute on each entry of `items` in the `anthropic_organization_users` data source of the Anthropic Terraform provider (public beta). It holds the organization role of the user. Nine values are available: "admin", "billing", "claude_code_user", "developer", "managed", "membership_admin", "owner", "primary_owner" and "user".

```hcl
data "anthropic_organization_users" "all" {}

output "roles" {
  value = data.anthropic_organization_users.all.items[*].role
}
```